**`claude_science_local_work_import_enabled`**

The `claude_science_local_work_import_enabled` update type records a change to a Claude Science setting: the one that lets members access projects, sessions, and artifacts previously saved on their computer under other sign-ins, and add them to their account in the organization. It appears in the `updates` array of a `ClaudeOrganizationSettingsUpdated` activity from the Claude API's `GET /v1/compliance/activities`. `current_value` and `previous_value` are optional booleans or null.

```json
{
  "type": "claude_science_local_work_import_enabled",
  "current_value": false,
  "previous_value": true
}
```